Suppose a travel booking server built on the Model Context Protocol (MCP) is about to finalize a reservation but doesn't know which seat or room type the traveler wants, or has no contact number. Demanding all of this at the start would be rigid, and failing on the missing data would end the workflow. MCP gives the server a third option: pause and ask the user for exactly those inputs through the client. The client feature behind this is named elicitation.